**Q: One of our machines runs a Claude Code build older than v2.1.319. A hook deferred an MCP tool call, the server was disconnected when we resumed with a prompt, and Claude simply replied as if nothing was pending. Where did the call go?**

It was dropped. Before v2.1.319, if you resumed with a prompt while a deferred call's tool was unavailable, Claude Code answered the prompt without the tool's result and discarded the call. A deferred call is one that a `PreToolUse` hook paused by returning `"defer"`.

On those older versions, wait until the tool is available and then send a new prompt. From v2.1.319 the behavior differs: the call stays pending, your prompt doesn't reach Claude, and the run exits with code 1 until you run or drop the call.